**Four wrong assumptions about Claude's computer use toolset**

*"The API will shrink my screenshot if it is too big."* With `computer_toolset_20260801`, the Claude API toolset that gives Claude screenshot, mouse and keyboard control of a desktop your application runs, nothing is downscaled on your behalf. A screenshot or zoom image in a `tool_result` that exceeds the model's image limits is rejected with a validation error. The toolset also has no display dimension settings to adjust. For an oversized screen, your code resizes each screenshot and scales Claude's coordinates back to the original screen, and those two steps are sufficient.

*"A Mac screenshot has the same size as the screen I click on."* macOS Retina displays capture at a device pixel ratio of 2, so the image has twice the resolution of the logical screen coordinates. Pick one correction: downscale the image by 2x before sending it, or halve the coordinates that Claude returns before clicking.

*"Once a screenshot is cleared, it stops counting."* Tool result clearing saves tokens and does not invalidate Claude's thinking. The cleared screenshots nevertheless still count toward the API's limits on image count and request size, so clearing does not keep a long session under those limits.

*"More cache breakpoints in the latest turn mean better caching."* Prompt caching allows four `cache_control` breakpoints. Claude often sends several actions in one turn, which is called a batch action, and several breakpoints inside one batch act as one while each still uses up a slot. Put one breakpoint after the system prompt and tool definitions. Place up to three more on the most recent turns, one on the last `tool_result` block of each, and advance them every turn.